**Does `changed` fire on every re-save?**

*I believed any second save of a Security posture attestation counted as `changed` in the Compliance API Activity Feed. Then I saw `renewed`. How are these divided?*

The `action` field of `org_security_control_attestation_updated` has five listed values:

- `attested`: an attestation was recorded for a control that had none.
- `changed`: it was saved again with another value.
- `renewed`: it was saved again with the same value.
- `cleared`: a person cleared it.
- `lapsed`: it ended automatically, not by a person.

So a second save is `changed` or `renewed` depending on whether the value differs. There is one dated exception: a `changed` activity created on or before October 23, 2026 (UTC) can also record a save with the same value. Pass through any `action` that isn't listed.